**How an MCP client describes what it supports**

A Model Context Protocol (MCP) client may support listing roots, sampling from an LLM, elicitation from the server, optional extensions or experimental features. Schema version 2026-07-28 gives each of these an optional field: `roots`, `sampling`, `elicitation`, `extensions` and `experimental` (the first two are deprecated as of that version). These five are the known capabilities, and a client is free to define further capabilities of its own beyond them. The interface that holds them all is named `ClientCapabilities`.